A research head at an asset manager notices that her analysts spend most of their week constructing spreadsheets and little of it questioning the assumptions inside them. She asks how other firms have used AI to shift that balance.

Two customers quoted in Anthropic's announcement of Claude for Microsoft 365 spoke to this. One said of Claude for Excel: "Analysts are using it to build and update coverage models, separate signal from noise, and pressure-test their work — all with a step-change in efficiency." Another said Claude in Excel lets their teams "build an initial version of complex models faster, enabling them to focus on refining the model, pressure testing inputs and assumptions, and exploring more scenarios and trade-offs." That second customer added that this helps them have richer, deeper client discussions earlier. Both are the customers' own reports.